Every week an office manager at a property firm has Claude Code fill in the same PDF form with new tenant details. The steps never vary, yet the code for filling the fields gets worked out from scratch each time, and that costs tokens.

The Claude Code article "Loop engineering: Getting started with loops" recommends using scripts for deterministic work, meaning work whose steps are fixed. Its reason is cost: running a script is cheaper than reasoning through the steps. The article's own example matches this office closely. A PDF skill can ship a form-filling script that Claude runs each time, instead of re-deriving the code. A skill is a set of instructions for Claude written in a SKILL.md file. The manager can have the form-filling code written once, package it with the skill, and let each weekly run execute it.